A podcast app summarizes its whole back catalog with Claude. The developer's first attempt was one enormous submission that nobody checked for a day, and a mistake in the request format turned out to affect every item.

Four habits make the Message Batches API, Claude's asynchronous bulk route for Messages requests, easier to run. Before submitting, he should send one request of the same shape through the Messages API as a dry run, which helps avoid validation errors. A very large dataset is more manageable when divided across several batches, perhaps one per show. While batches run, his code should check their status regularly. Finally, it needs retry logic for requests that failed, so that episodes without a summary get submitted again.